Webhooks in Claude Managed Agents notify a developer when an agent has finished. The feature follows from defining an outcome, which is a rubric for what a good output looks like. Once the outcome is defined, the developer can let the agent run and receive notice by webhook when it is done. Anthropic introduced the feature at Code w/ Claude SF 2026.